A graduate student has just received gene expression data from thousands of individual cells. She needs to check its quality, group similar cells, look at the plot and then zoom in on the immune cells.

Anthropic's Claude Science product guide uses this kind of job as its example task for Claude Science: "Run QC and clustering on this scRNA-seq dataset, show me the UMAP, then subset to immune cells and redo the marker analysis." QC is quality control, scRNA-seq is single-cell RNA sequencing, and a UMAP is a plot that places similar cells near each other. The guide lists Claude Science as best for end-to-end research analysis with full provenance, spanning literature, pipelines, figures and writeup. Her request chains several analysis steps with a figure in the middle, which matches that description.